A team lead suspects that an old internal script is still looking up who belongs to her workspace, even though the project it served ended months ago. Nothing gets modified, so she assumes no trace exists.

Reads of workspace membership do leave a trace in the Claude Compliance API activity feed. Two types cover them. `platform_workspace_member_viewed` records that a single member was viewed and carries that member's tagged ID in `user_id` along with `workspace_id`. `platform_workspace_members_listed` records that the workspace's members were listed and carries `workspace_id`.

```
GET /v1/compliance/activities?activity_types[]=platform_workspace_member_viewed&activity_types[]=platform_workspace_members_listed
```

She keeps the results matching her `workspace_id` and inspects each `actor` to see who did the viewing or listing. On the viewed activity, `user_id` is the person who was looked at, not the one looking.